**Our frontend filters responses down to `text` blocks. Users watch a spinner for minutes while Claude Sonnet 5.5 works. What are we dropping?**

You're dropping the model's progress notes. Between tool calls, Claude Sonnet 5.5 writes user-facing notes on what it just found and what comes next. Only short remarks arrive as `text`. A note longer than a sentence or two arrives as a progress-update `thinking` block, and its text is empty at the default `thinking.display`.

Get the note summaries, then render every `thinking` block that has text. With adaptive thinking, set `display` to `"updates"` and send the `thinking-display-updates-2026-08-18` beta in the `anthropic-beta` header. With `between_tools` thinking, the blocks already hold summaries. This matters most in chat interfaces and other products that users follow in real time.